MCP (Model Context Protocol) matters to end-users, the people who use AI applications and agents, because it results in more capable ones. An application or agent connected through this open-source standard can access the user's data and can take actions on the user's behalf when necessary.